Developers whose Zoom Video SDK for Windows project fails to compile or link have a list of common errors and their fixes to check against. The list includes a missing `uint32_t`, an undeclared `YUVRawDataI420`, an unresolved `CreateZoomVideoSDKObj` and a missing `sdk.dll`. It is published as the Build Errors Guide, part of the video-sdk skill in the partner-built Zoom plugin (`partner-built/zoom-plugin`) of the GitHub repository anthropics/knowledge-work-plugins.